Services in Go, Java and Ruby make up a ticketing system for concert venues, and none has had its Anthropic dependency bumped in a while. They call Claude on Amazon Bedrock (`bedrock-runtime`), and requests aren't being credited to venues.

Attribution to end customers comes from Claude Platform user profiles, and SDK version matters. The latest `bedrock-runtime` client takes the user profile ID the same way the `bedrock-mantle` client does, placing it in the body's `user_profile_id` field. That client is `AnthropicBedrock`, or by language: `bedrock.WithLoadDefaultConfig()` in Go, `BedrockBackend` in Java, `Anthropic::BedrockClient` in Ruby, `AnthropicBedrockClient` in C#, `Bedrock\Client` in PHP and `bedrock::Client` in Rust.

An earlier version leaves the request unattributed unless you add the ID yourself. Some models need an earlier SDK version, so the team should check its models before upgrading, and add the ID manually wherever a service stays behind.